Marcus sells commercial cleaning contracts. One prospect in his contact list opened several of his emails last spring and has done nothing since. He needs to know whether that person counts as warm and how to open the conversation.

The lead-triage skill in Anthropic's Small Business plugin sets a time limit so that old activity does not inflate scores. It tells Claude to cap engagement signals, such as email opens, at 30 days. When every signal for a lead is older than 30 days, the engagement score is 0, and the talking point for the call carries this note:

```
"Engagement signals are stale (last: [date]) — approach as cold outreach."
```

For Marcus's prospect, that means no engagement points, a visible date of last activity, and a clear cue to treat the call as cold outreach.